An astronomy club's observing-guide agent hands each target object to a copy of itself, which suits a request for four galaxies. Once a season, someone asks for a survey drawing on dozens of observing reports, and the prompt says nothing about jobs that size.

With a roster of only `{"type": "self"}`, a Claude Managed Agents (beta) agent keeps dynamic workflows on through `"workflows": {"type": "enabled"}` in its `multiagent` block. A workflow run handles work with many pieces better than a roster does, and the `system` prompt must state when to start one, for example: "When a request needs dozens of sources read, start a workflow run that reads them in parallel and combines the findings."

One exception applies. An agent that answers questions one at a time and delegates a single question's reading to its copies sets `workflows: {"type": "disabled"}` and omits that sentence, unless a question spans hundreds of documents.